The Grants page in the Claude Console can be missing for two reasons. Either Anthropic has not yet issued the organization a grant for a program such as the Cyber Verification Program, or the signed-in user is not an organization Admin. The remedy is to contact the organization's Anthropic account team or the organization's admin.